A grant writer's developer keeps local copies of proposal drafts that are also stored through the Claude API. Before pushing an edit, she wants to know whether her copy of a draft has fallen behind the stored one.

Each memory, a text document in a Claude API memory store (beta), has a `content_sha256` field suited to this check. It is the SHA-256 digest of the UTF-8 `content` bytes, written as 64 lowercase hex characters. The server applies no normalization, so hashing the same bytes locally gives the same value:

```python
import hashlib

local_hash = hashlib.sha256(local_text.encode("utf-8")).hexdigest()
is_stale = local_hash != memory["content_sha256"]
```

Here `memory` is the parsed JSON response and `local_text` is her unedited copy. A mismatch means the two texts differ. The same locally computed hash can also serve as the value of a `content_sha256` precondition when she updates the memory.